`sessions.update()` in Claude Managed Agents can replace `agent.tools` and `agent.mcp_servers` on an existing session, as long as the session is `idle`. The change is a session-local override, so the agent object keeps its original definition. `vault_ids`, the list of credential vaults attached to the session, falls outside what the method can change: it is create-only and is fixed once the session exists.